An engineering lead at a logistics firm has a list of almost twenty ideas for speeding up a Claude API agent, and a testing budget that covers only a fraction of their combinations. The Claude Cookbook's latency optimization guide (November 2, 2026) faced the same limit and narrowed the field before running its final test.

It sorted the levers into three groups. Clear wins help latency and cost without any tradeoff. Ruled-out levers don't fit the product's shape, degrade latency, or push accuracy below the quality bar. The remaining levers sped things up alone, but their interactions were unknown.

The lead can follow the same order: switch on the clear wins as the new baseline, drop the ruled-out group, and run every combination of the last group only. In the guide, that came to 32 settings, and each product then picked the fastest one that cleared its quality bar.